# Decision guide: preparing a Helm rollout of an MCP tunnel stack

These questions cover a change or upgrade to an MCP tunnel stack in Claude Enterprise on Kubernetes.

**Is the tunnel a research preview tunnel?** Open its page in claude.ai. A **Beta** badge, a **Beta token**, or a missing **Connect tokens** section marks a research preview tunnel. In that case, read the separate instructions for upgrading from research preview before anything else.

**Which instructions fit your deployment tool?** Argo CD and `kubectl apply` installs follow the Helm instructions, except where an instruction names the tool. Whatever the tool, apply the change after you edit a setting on a running install.

**How long do open calls need to finish?** A tunnel client that is stopping gives open calls time to end, and `gateway.drainSeconds` sets that time. Keep the default of 60 seconds if calls end within it. Raise it for longer calls, up to the maximum of 300.

**Must you run at the tunnel client limit?** If so, use a strategy in which an old pod stops before a new one starts. Add `strategy` under the `gateway` key already in `values.yaml`. This example also lengthens the drain time:

```yaml
gateway:
  drainSeconds: 120
  strategy:
    type: RollingUpdate
    rollingUpdate: {maxSurge: 0, maxUnavailable: 1}
```

**How many replicas do you run?** With that strategy and a single replica, the cluster loses its connection during the rollout. If the replacement pod can't connect, the outage continues.